After comparing drafts, the founder of a lesson-planning app settles on Claude Sonnet 5.6 for semester-long curricula. The app's infrastructure is on AWS, and the curricula often stop before the final weeks. Which AWS route lets that model pick up an unfinished answer?

The feature is Resumable Messages, in beta, which pauses a long turn with a resumption token so that a later request can continue it. AWS offers three routes: Amazon Bedrock, Amazon Bedrock (bedrock-runtime) and Claude Platform on AWS. Claude Platform on AWS is the only one that lists Claude Sonnet 5.6 for Resumable Messages, and the same is true of Claude Opus 5.6.

The founder can send these requests through Claude Platform on AWS. Staying on Bedrock means another model, such as Claude Sonnet 5.5, which both Bedrock offerings list. Neither offers the feature in AWS GovCloud, and bedrock-runtime requires InvokeModel, not Converse.